A hotel concierge chatbot sends the same long system prompt to the Claude API on every call. The team never logged token usage, but their server logs hold a timestamp for each request, and they want to know how often a reused prefix would be served from the prompt cache.

Those timestamps support a simulation called the TTL walk. TTL is the time a cache entry stays alive. Sort the timestamps, then count a hit whenever the gap to the previous request is less than or equal to the TTL:

```python
def ttl_walk_hits(timestamps, ttl_seconds):
    ts = sorted(timestamps)  # seconds
    return sum(1 for prev, cur in zip(ts, ts[1:])
               if cur - prev <= ttl_seconds)
```

The comparison is with the previous request, not with the first one, because cache reads refresh the entry. The result is an estimate drawn from the hotel's real traffic pattern.